The `server` field of a Claude Code MCP tool hook (`"type": "mcp_tool"`, a hook that calls a tool on an MCP server) identifies the configured server to call. For a server bundled with a plugin, the value is the scoped name in the form `plugin:<plugin-name>:<server-name>`. The bare server key is not the value to use there. A server named `db` in a plugin named `my-plugin` is written like this:

```json
"server": "plugin:my-plugin:db"
```